Developers who check an agent's output by hand after every feature can pass those checks back to the agent. Turning each manual check into a skill lets Claude in Claude Code test and repair its own work, which frees the developer for other tasks in the meantime. Delba de Oliveira described this approach on July 22, 2026, in the article titled "Building verification loops in Claude Code with skills."